The append-deferred pattern adds a tool to a Claude API conversation already under way while keeping earlier thinking valid on models with preserved thinking, such as Claude Fable 5.2 and Opus 5.5+. It has two steps. The definition is appended to `tools` with `defer_loading: true`, and a `tool_addition` block in an appended `role: "system"` message announces it (beta `mid-conversation-tool-changes-2026-07-01`). The append is safe because a deferred tool that nothing has referenced yet lies outside the compared prefix, the record that thinking blocks are checked against. A regular, non-deferred tool must never be appended.